After hours of interviewing a family in person, a social worker returns to the office for another 6-8 hours of writing up notes and an assessment, and administrative work takes up 50% or more of such workers' time. That description was given in Anthropic's customer case study by Felicia Curcuru, who is co-founder and CEO of Binti, a technology company serving child welfare agencies.